**Per-request cost and duration in Claude Code telemetry**

To see the estimated cost of each API response in Claude Code, along with the model and how long the request took, read the event logged for API responses. Cost is available in dollars as `cost_usd`, or as an integer count of millionths of a dollar in `cost_usd_micros`; both are estimates. `model` and `duration_ms` sit alongside them. Two identifiers are included: the API's `request_id`, and `client_request_id`, a UUID that the client generates and sends in the `x-client-request-id` header. The OpenTelemetry event is `claude_code.api_request`, and its `event.name` is `"api_request"`.